Picture a unified diff against a Claude app's system prompt with three hunks: one rewrites a paragraph, one adds a rule, and one removes a conflicting sentence. In eval hill-climbing this is an acceptable proposal if all three address the behavior that most often loses points on the target metric. A fourth hunk aimed at a different problem would break the terms. Those terms, exactly one concrete change with every hunk serving one behavior, are what the analyzer subagent is asked for when it reads train transcripts.